**Q: Our sales team uses Gong, and I do most of my prep work in Claude. Is there anything that connects the two, and what would I actually get out of it?**

Yes. The Claude marketplace lists a Gong plugin, which brings revenue insights from Gong AI OS data into Claude workflows. According to the plugin's listing, it helps teams do three kinds of things with that data: ask questions, generate briefs, and surface particular kinds of information. The listing names four things that it can surface, which are risks, objections, next steps and stakeholder context. In each case the material comes from Gong AI OS data, and the work takes place within your Claude workflows.